Claude Cowork is more powerful when it works directly with the systems a person already uses, such as NetSuite for ledger data or Microsoft 365 for Excel workbooks. The decisions about permissions and access stay with the user. These links are called connectors, and the place to add them in Cowork is Customize → Connectors.